**The `client_id` in the request Claude sends to my connector doesn't match my OAuth app in the Claude Console. Is something misconfigured?**

The two values identify different things, so a mismatch is expected. With signing in with Claude (beta), a person who clicks **Continue with Claude** while adding your connector is sent by Claude to your authorization endpoint, at a URL like this:

```text
https://auth.example.com/authorize?response_type=code&client_id=CLAUDE_CLIENT_ID&...&idp_hint=claude
```

In that request, Claude is the OAuth client asking for access to the person's account with you. `CLAUDE_CLIENT_ID` therefore stands for the client ID that your server uses for Claude. It is not the client ID of your OAuth app. The `idp_hint=claude` parameter at the end asks you to sign the person in with Claude and skip your login form.